A financial analyst's new chats always open on the company's standard model, as IT intended. A few times a week he switches to a second model for deep work and raises its thinking. He notices that the second model comes back with his preferred level already selected, and wonders whether IT's rule is broken.

It's working as designed. His company runs Claude Desktop on third-party (3P) with `alwaysStartWithDefaultModel` set to `true`, which starts each new chat, task, and Code session on the default model at its starting effort level. In Claude Desktop 19.56994.0 or later, the app remembers the effort level that a user picks for any model other than the default, and uses it the next time the user picks that model.

The default model is different: an effort level chosen for it lasts only for that conversation or session.